**Q: To predict the size Claude shrinks my photos to, I scale the longest side down to the model's maximum edge. My overlays are still a bit off. What am I missing?**

You are applying one limit out of two. Claude resizes an oversized image to the largest aspect-preserving size that fits both the long-edge limit and the visual-token limit, where tokens are `ceil(width / 28) * ceil(height / 28)`. Those limits are 2576 px and 4784 tokens for Claude 4.7 and later models, and 1568 px and 1568 tokens for all others.

For most photos and screenshots the token limit is the one that decides, so the real size comes out smaller than your edge-based estimate. Compute the largest size that passes both checks and use that in your overlay math.